During a holiday sale, a furniture retailer's shopping assistant keeps hitting its Claude API rate limits. A developer sketches a workaround: alternate requests between US and worldwide processing to double the allowance, and add a European location as a third lane.

Neither idea works under the current limitations of Claude Platform data residency. Rate limits are shared across all geos, so switching the `inference_geo` parameter, which selects where inference runs on Claude 4.6 and later models, draws on the same limits. The third lane doesn't exist, because `"us"` and `"global"` are the only inference geos available. Workspace geo, the separate setting for where data is stored at rest and endpoint processing occurs, offers only `"us"` at present. She should pick a geo based on where inference should run and plan traffic against one shared set of limits.